Tomás runs customer support and uses Claude Cowork to update tickets through a connector. Every new task asks him to approve the tool that makes changes, and the "Allow for all tasks" choice is grayed out. He suspects the tool is blocked for him.

The tool isn't blocked. What he sees matches the state of a Cowork organization setting called Allow "Always allow" for connector tools, which gates write-capable connector tools and is off by default. While it is off, those tools still work in Cowork, but "Allow for all tasks" can't be selected and members approve each task.

Tomás can keep working by approving the tool task by task. If the team wants to approve once for all tasks, the organization has to turn that setting on; on a Claude Enterprise plan, a more generous custom role grant can't override it.